`KeyError: 'prev_page'` shows up in the logs of a brewery's inventory assistant. Its Python code parses raw JSON from Claude Managed Agents (beta) list calls with one shared function, which ran cleanly on sessions and crashed the first time it handled the list of vaults.

The function assumed that a missing previous page is always reported as `null`. That holds for `GET /v1/sessions`, currently the only endpoint with backward pagination, where `prev_page` is `null` on the first page. On endpoints that don't support going backward, the field is absent from the response altogether.

A lookup that tolerates absence handles both shapes:

```python
prev_cursor = body.get("prev_page")  # None if null or absent
```

To tell "first page of sessions" apart from "no backward paging here", the code tests `"prev_page" in body`.